**Soft-letter and filing check in the cease-desist skill**

The ip-legal cease-desist skill in Anthropic's claude-for-legal repository reads three more practice-profile entries while calibrating a cease-and-desist (C&D) letter to posture: `When we send a C&D`, `When we send a soft letter first` and `When we just file`. If the facts suggest a soft letter or a direct filing under those entries, the skill tells Claude to flag it before drafting: "Per your enforcement posture, this pattern matches [soft letter / filing]. Do you still want a C&D, or would you prefer [alternative]?"